**Blocking every claude.ai connector that shares a URL**

Several claude.ai connectors can sit at one URL, and an administrator may want Claude Code to block either one of them or all of them. Denying the exact URL blocks the whole group. Denying a name hides just the connector so named, a narrower effect that began on November 20, 2026 with version 2.1.330. Both kinds of entry belong in `deniedMcpServers`, so a list that relied on one name to cover its URL neighbors needs a URL entry.